**Typed API errors must pass through a parse-error guard**

Typed API errors in the Claude SDKs, such as `RateLimitError` and `AuthenticationError`, signal problems unrelated to tool JSON. A handler added to catch unparseable input from an `eager_input_streaming` tool (unbuffered tool-input streaming) should rethrow them and catch nothing but the parse error, which in Python is `ValueError`. Otherwise a rate-limit or authentication failure would be misread as bad JSON. The number of retries should also be capped.